Devon keeps the books for a small language-tutoring business that bills students through Stripe. Several payments have been contested, and before adopting a tool to help answer them he wants to know which steps it handles and how the final reply actually goes out.

ChargebackDesk, a plugin in the Claude marketplace for responding to Stripe chargebacks and disputes before the deadline, describes both in its listing. It lets a user do three things: see each dispute, gather evidence from their own records, and review the response.

Sending takes place elsewhere. The listing says, "It is sent from our website, by your tap or Autopilot." So the response leaves from ChargebackDesk's website in one of two ways: Devon taps to send it himself, or Autopilot, the alternative to the user's tap, sends it.